A lighting hobbyist's Model Context Protocol (MCP) server needs a hex code to set a lamp, but he wants his family to see ordinary color words and pick exactly one.

The titled single-select enum fits this elicitation, a request for user input that the client displays. SEP-1330, created 2025-08-11, builds it from standard JSON Schema keywords instead of the legacy, non-standard `enumNames`:

```json
{
  "type": "string",
  "oneOf": [
    { "const": "#FF0000", "title": "Red" },
    { "const": "#00FF00", "title": "Green" },
    { "const": "#0000FF", "title": "Blue" }
  ],
  "default": "#00FF00"
}
```

The `oneOf` array takes the place of `enum`. Each object carries the value in `const` and the display name in `title`, and `default` gives the `const` value, so green is written as `#00FF00`. SEP-1330 is Final and historical, and the current MCP specification is the authority.